**My tool definitions almost never change, but the briefing in my system prompt is refreshed daily. Am I stuck with one Claude cache marker for both?**

No. Claude prompt caching permits up to 4 cache breakpoints, each set with `cache_control`, and your setup is one of the standard reasons to use several: sections that change at different frequencies can be cached separately. The other two reasons are wanting tighter control over exactly what gets cached, and securing a hit when a growing conversation moves your breakpoint 20 or more blocks beyond the last cache write. If you also enable automatic caching with a top-level `cache_control` field, it takes one of the 4 slots, and the API returns a 400 error when 4 explicit breakpoints already exist.